A press release, news article or earnings-call recap may report a charging operator's results, yet none would pass one criterion in a research-brief rubric written for Claude Managed Agents (beta). That criterion demands GAAP net income or loss from the operator's latest 10-K or 10-Q, with the sec.gov filing as the citation. The task handed to the writer agent names the topic only as "Named-operator economics." This is how the Claude Cookbook's Outcomes example makes the grader's rubric more detailed than the task description.